**I use Anthropic's `ant` CLI in three places: my desktop, a remote dev box, and a CI pipeline. Same login method everywhere?**

No, each gets its own treatment. On your desktop, run `ant auth login`, which opens a browser-based OAuth flow against the Claude Console so that you can call the Claude API. On the remote box, or anywhere without a local browser, add a flag:

```bash
ant auth login --no-browser
```

The CLI prints the authorize URL; open it, then paste the returned code back into the terminal. The pipeline is different. Interactive sign-in is intended for local development and scripting on your own machine, so non-interactive workloads such as CI, servers and containers should use Workload Identity Federation instead.